**Code review: error handling in `book_room`**

This review covers a tool on a room-booking MCP server built with version 2 of the MCP Python SDK. The submitted code:

```python
@mcp.tool()
async def book_room(room_id: int, day: date, hour: int) -> dict[str, Any]:
    response = ...  # send the booking to the booking API
    if response.status_code == 404:  # no room has this ID
        return {"error": "Bad room ID."}
    ...
```

**1. Raise the error instead of returning it.** Every tool result has an `isError` field that is true when the tool failed. Returning a dictionary sends the text but doesn't set `isError` to true, so the failure looks like a successful answer. Raise a `ToolError` for each problem this tool can run into.

**2. Add the next step.** An error message should tell Claude what went wrong and what to do next. "Bad room ID." barely covers the first half. Suggested replacement:

```python
from mcp.server.mcpserver.exceptions import ToolError

if response.status_code == 404:
    raise ToolError(
        f"No room has the ID {room_id}. "
        "Call find_available_rooms to look up the room's ID."
    )
```

**3. Catch the exceptions you expect.** Nothing here handles a lost connection or a timeout while the booking is being sent. Catch those and replace them with your own messages. You don't need to catch every possible exception.

**4. Warn against retrying.** `book_room` makes bookings, so a failed call might already have changed data. Where that's possible, the message should tell Claude not to retry the call. Include that instruction in any message from item 3 where the booking may have gone through.